An `anthropic_skill` resource in the Anthropic Terraform provider manages a Claude skill, which is a directory of files with a `SKILL.md` at its root. Destroying the resource deletes the skill along with every version of it that has been published. Replacing the resource has the same effect on those versions: all of them are deleted, not only the newest one.